Zoom's official OpenAPI specifications leave out many of Zoom's modern APIs. The OpenAPI reference of the partner-built Zoom plugin for Claude, found in anthropics/knowledge-work-plugins, names nine that are not covered: the Phone API, Team Chat API, Mail API, Calendar API, Rooms API, Clips API, Whiteboard API, Contact Center API and AI Companion API. It adds that 20+ other modern APIs are missing from the specs as well.